**Q: I'm running `claude mcp add --web` to put an MCP server on my claude.ai account. It printed a message partway through. Does any message mean it has quit?**

No. In Claude Code, `claude mcp add --web` adds a remote MCP server to your claude.ai account as a connector, and stopping at a message is its default, but several messages are notices after which it carries on. Four of those are:

- `Claude Code couldn't check the claude.ai connector directory`
- `Your claude.ai account already has a connector`
- `MCP server has the same address`
- `Claude Code can't tell yet whether`

Two others, `isn't connected yet` and `Couldn't check with claude.ai`, also let the command continue unless the message begins with `Stopped waiting`. These quotes are fragments of longer messages, so match on the fragment.